The Tres Finance `triggerCommit` mutation, which starts a commit (a run of on-chain data collection), returns three fields. `status` is a Boolean: `true` means the commit was accepted and enqueued, and `false` means the trigger itself failed. `message` is a short human-readable string such as `"Commit triggered"`. `commitId` is a UUID that identifies the run so it can be referenced later. The `tres-data-collection-commit` skill in the TRES Finance plugin for Claude Code shows a successful result like this:

```
  Status:    true
  Message:   Commit triggered
  Commit ID: c93a6d31-2f98-4eae-859f-80b010048fbd
```